For one throwaway experiment, a build engineer wants Claude Code to skip saving copies of the files Claude edits. Tomorrow's regular work should still be undoable, so he doesn't want to change his saved preferences and remember to change them back.

The environment variable `CLAUDE_CODE_DISABLE_FILE_CHECKPOINTING` is the per-session override for this. Set to `1` for that session, it turns off file checkpointing, the snapshots that `/rewind` uses to restore files.

It works alongside the `fileCheckpointingEnabled` setting, and "off" wins in both directions. While the variable disables checkpointing, `"fileCheckpointingEnabled": true` in a settings file can't bring it back. When the setting has turned checkpointing off with `false`, the variable can't re-enable it either. If `/rewind` later can't restore files, he should check both places.